**Keeping a data team's worker out of a support team's workspace**

Imagine a data team and a support team that each run a self-hosted worker for Claude Managed Agents (beta) on Claude Models on Google Cloud (Anthropic managed), and neither should reach the other's workspace. Sharing a project defeats that goal, since the role each worker holds (`roles/claude.user`) spans the project's workspaces. The layout that separates them is two projects, which brings two Anthropic organizations with it.